Consultants at an advisory firm build personal plugins and pass them to colleagues. A developer writing an internal dashboard wants to show who can use each one, with a button to revoke access.

For member-owned plugins (`owner.type` of `user`) in the Claude Enterprise Plugins API, access is determined by shares. The owner shares the plugin in claude.ai with every member, with a group, or with named members. The dashboard can read them with `GET /v1/organizations/plugins/{plugin_id}/shares`, but the API cannot change shares, so the revoke button can't be built on it.

A listed share also doesn't prove access. If the organization has turned off a kind of sharing in its claude.ai settings, shares of that kind still appear but give no one access while the setting is off. The list itself does not show whether it is off.